Noor is designing an AI coding assistant that users will connect to many different servers. Her first draft keeps a hand-edited spreadsheet of which server offers actions, which offers data, and which can push updates, and it goes stale quickly.

Model Context Protocol (MCP) applications solve this with an MCP client manager. The application is the MCP host, and it creates one MCP client for each server. The client manager connects to the configured servers and stores their discovered capabilities for later use. In protocol version `2026-07-28`, those capabilities come from the `server/discover` response.

The application consults the stored information to determine which servers provide tools, resources or prompts, and whether they support real-time updates. When a server reports `"tools": {"listChanged": true}`, for instance, Noor's assistant knows it offers tools and can send tool-list change notifications over a `subscriptions/listen` stream.